**Which Xcode version for the Claude Code Desktop simulator pane? Do I have to move to 27?**

No upgrade is forced on you. For the iOS Simulator pane in Claude Code Desktop, the public beta macOS feature that streams your app from Apple's simulator beside the conversation, Xcode 26.x or Xcode 27 is recommended, and the pane works with either one. Certain devices raise the bar. Testing on an iPhone Duo simulator takes Xcode 27.1 or later, along with additional requirements beyond the Xcode version. Apple TV and Apple Vision Pro simulators, used for tvOS and visionOS apps, come with additional requirements of their own as well.